All the pieces finished overnight, yet the final digest never appeared. A gardening magazine's developer had capped spending on a Claude Managed Agents (beta) session that summarises reader letters, and the log shows an idle with `budget_reached` followed by `workflow_run.status_ended`.

The letters were handled by a workflow run, the kind of job an agent starts through dynamic workflows. Ordinarily the server sends the agent an ending notice when a run ends, and the agent takes a turn on it. When the run ends while the session is paused at its budget, that turn is held back. It happens only after the client raises or removes the budget.

Waiting longer changes nothing, so the client handles `budget_reached` in its own code. Once the budget is raised or removed, it goes on waiting for a `session.status_idle` with `end_turn` and no run open. A budget's amount is in cents: "500" is $5.